Working with SharePoint lists, SharePoint HTML pages, OneNote and sharing links from inside Claude Desktop became possible for organizations that use their own inference provider, as the Claude changelog announced on Dec 10, 2026. Access is limited to what the permission settings allow. The feature that carries these additions is the built-in Microsoft 365 connector, and the edition that received them is called Claude Desktop on third-party (3P).